Three pieces of context reach Claude each time any administrator asks something in the question panel of the Claude for Government admin portal: the asker's role, the open organization's name, and its saved settings. Ask Claude, as the panel is called, supplies them with all questions. Its answers rest on deployment data of this kind and on Anthropic's documentation.